While inspecting a refusal from Claude, the developer of a bakery's custom-cake assistant finds a credit token but no value for the flag that the code checks before resuming a half-finished reply. Playing safe, the code restarts the answer from scratch.

That caution is misplaced. In fallback credit, the Claude Platform beta (`fallback-credit-2026-07-01`) that bills a token-carrying retry on another model at cache read prices, some cloud platforms can leave `fallback_has_prefill_claim` out of `stop_details`. An absent flag is no reason to skip the continuation, the retry that appends the partial response as an assistant message. Only an explicit `false` rules it out, which Python expresses like this:

```python
details = response.stop_details
if details.fallback_has_prefill_claim is not False:
    ...  # queue the continuation retry with the token
```

Should the API reject that continuation with a 400 error, the code steps down to resending the original request with the token.